**Is `resource_arn` on my Bedrock agent the ARN of its IAM role? And which of the computed fields change when I update the agent?**

It isn't the role's. On the Anthropic Terraform provider's `anthropic_beta_bedrock_agent` resource, the read-only `resource_arn` is the ARN of the agent itself. It never changes, and it is null for an agent that was created without one.

Two read-only attributes track updates. `version` starts at 1 and increments when an update changes the agent, and `updated_at` records when that version was written. Two others are identical on every version: `created_at`, the time version 1 was created, and `created_by`, the caller that created the agent (null when no creator was recorded). Finally, `archived_at` tells when the agent was archived and is null if it is not archived.